**Q: I found INC-2028.md in Anthropic's On-Call Kit repo. It reads like a real CI outage, but it's just made-up test data, right?**

Right. The file `test-fixtures/corpus/threads/INC-2028.md` in anthropics/oncall-kit carries the heading "INC-2028 — 2026-06-24 (FICTIONAL — test fixture)", and its people, dates and details are invented.

The thread depicts a short CI incident. An alerts bot reports that `runner-orphans` is firing, and the on-call engineer, a fictional Dan Kovac, picks it up. He checks `runner.available` by pool and the autoscaler logs, runs the read-only `kubectl get nodes | grep NotReady`, and compares node image and driver versions against the last known good. His root cause is "orphaned agents after spot reclaim", and his fix is "reaped." At +14m, metrics are back to baseline and he resolves the incident.